**Q: I already handle mixed, one-way and shared raw audio in the Zoom Video SDK for Linux. Do the virtual speaker callbacks follow the same pattern?**

They do. The Linux API reference in the partner-built Zoom plugin lists three virtual speaker callbacks in `IZoomVideoSDKDelegate`, the session event interface, and they match the raw audio trio in kind and in arguments. `onVirtualSpeakerMixedAudioReceived` and `onVirtualSpeakerSharedAudioReceived` each take an `AudioRawData*`, the PCM audio handler. `onVirtualSpeakerOneWayAudioReceived` takes that pointer and an `IZoomVideoSDKUser*` as well. The names begin with `onVirtualSpeaker` and end in `AudioReceived`, where the raw audio names end in `AudioRawDataReceived`.

```cpp
virtual void onVirtualSpeakerMixedAudioReceived(AudioRawData* data_) = 0;
virtual void onVirtualSpeakerOneWayAudioReceived(AudioRawData* data_,
                                                IZoomVideoSDKUser* pUser) = 0;
virtual void onVirtualSpeakerSharedAudioReceived(AudioRawData* data_) = 0;
```